**`"SandboxNetworkAccess"` in the Claude Agent SDK**

`"SandboxNetworkAccess"` is a tool name that the `canUseTool` callback (`can_use_tool` in Python) can receive. That callback is the function an application passes in its query options to handle Claude's approval requests. This particular name means a sandboxed command needs network access. The callback's input argument carries a `host` field, and reading that field shows which host the command needs to reach.